Switching between AI services doesn't have to mean leaving your stored context behind. A person who arrives at Claude from another provider can carry that provider's memories in, and a person who wants a backup or plans to move elsewhere can take their Claude memory out. The first task is a memory import, which uses Claude's built-in import flow and is still experimental and in active development. The second is a memory export.